**`ANTHROPIC_CUSTOM_HEADERS` in Claude Code**

`ANTHROPIC_CUSTOM_HEADERS` adds custom headers to Claude Code's requests. Each header is written as `Name: Value`, and multiple headers are separated by newlines. In Claude Code v2.1.227 or later, a name or value that contains a character an HTTP header can't carry, such as a curly quote or a zero-width space, makes the request fail with an error that identifies the pair by position. The header names below are placeholders.

```bash
export ANTHROPIC_CUSTOM_HEADERS="X-Example-One: first
X-Example-Two: second"
```